**A low-tech audit for append-only history**

*Hey all. I'd like to check whether my agent loop modifies earlier turns, ideally just by looking at traffic. Is there a simple way? Using Claude Fable 5.1.*

Yes. Capture the exact requests the harness sends to the Claude API over a few ordinary turns, then compare each request with the one before it. They should be identical up to the newly appended turns.

Include the system prompt and the tool list in the comparison along with the earlier messages, because the prefix check on thinking blocks needs all three unchanged. A difference before the appended turns is a history edit. Typical culprits are a reminder that was injected and later removed, older turns summarized in place, or a modified system prompt.